**`/users/{id}/oncalls` does not exist in PagerDuty**

`/users/{id}/oncalls` is not an endpoint of the PagerDuty REST API, according to the pagerduty-api skill reference in Anthropic's claude-tag-plugins repository. A user's on-call periods come from the general on-call listing, filtered to that user's ID:

```
GET /oncalls?user_ids[]={id}
```

The `user_ids[]` filter is combined with `since`/`until` to set a time range and with `escalation_policy_ids[]` to narrow the results to particular escalation policies.